A recipe app has a pantry lookup function that returns a Python dict such as `{"flour": "500 g"}`. The developer needs to hand that dict back to the model in a way that ties it to the request that triggered the lookup.

The Claude API uses a `tool_result` block for this. When Claude calls a tool, the response holds a `tool_use` block with the tool name, a unique `id` and the structured `input`. The reply block copies that `id` into `tool_use_id`, and the dict is serialized to a JSON string for `content`.

In the Anthropic Python SDK, with `tool_use` as the block being answered and `result` as the dict:

```python
import json

tool_result = {
    "type": "tool_result",
    "tool_use_id": tool_use.id,
    "content": json.dumps(result),
}
messages.append({"role": "user", "content": [tool_result]})
```

In an agentic loop, this user message is appended right after the assistant message that contains the call.